**The four slots in the prompt of the Claude LangChain XML agent**

Tool descriptions, the previous conversation, the user's question and the agent's tool information each have a slot in the prompt used by the Claude Cookbook's LangChain XML agent tutorial (Python, langchain 0.1.11, published March 14, 2024). Their variable names are `tools`, `chat_history`, `input` and `agent_scratchpad`. The conversation slot arrives prefilled with an empty string as a partial variable:

```python
partial_variables={'chat_history': ''}
```

The template that defines these slots is the LangChain hub prompt `hwchase17/xml-agent-convo`.